Owner, Admin and User are roles in a Claude Team or Enterprise organization. An Owner changes organization settings, including the ones configured in Claude Academy's nonprofit AI use policy tutorial. An Admin invites and removes people but can't change those settings. A User uses Claude and sees only their own chats and what colleagues share with them.